**`stop_reason`, `stop_sequence`, `stop_details` and `diagnostics` in the Claude Messages API**

`stop_reason` is a top-level field of the JSON object returned by the Claude Messages API (`POST /v1/messages`). In the example HTTP 200 response from `claude-opus-5-5`, its value is the string `"end_turn"`. Three other top-level fields in that same response are present but carry `null`: `stop_sequence`, `stop_details` and `diagnostics`.

```json
{
  "diagnostics": null,
  "stop_details": null,
  "stop_reason": "end_turn",
  "stop_sequence": null
}
```

The excerpt shows only these four keys out of the full response object.